**Q: Can AdWhispr Ads find ads by idea, or do I need exact wording? And does it have keyword data?**

It can search by idea. The AdWhispr Ads plugin for Claude searches ads semantically, meaning by concept, so you can ask for a theme such as "social proof" or "founder story". Keyword data is covered too: the plugin gets real Google Keyword Planner data for any topic. A third research feature applies to TikTok, where it pulls a brand's ads and puts the proven winners first in the results.